No infrastructure to babysit: that was the most critical requirement when Brandon Fuller, CTO of the legal document delivery company ABC Legal, went looking for a platform to run the company's agents. He also required MCP wiring, memory primitives, model selection, workspace billing, observable sessions and versioning. Having compared several frameworks against this list, he settled on Claude Managed Agents as the organization's agentic harness, as Anthropic reported on August 17, 2026.